# Troubleshooting: plain-text helpers after adding tools to a Python Claude API app

**Symptom.** An application using the Anthropic Python SDK worked for ordinary chat, but after tools were added the code cannot see Claude's tool requests, or the message history lacks them.

**Cause.** The helper functions still treat every message as plain text. With tools, a message holds several content blocks, such as text blocks and tool use blocks (Claude's requests to run a tool). A chat helper that returns only text discards the rest.

**Fix 1: stop reducing the response to text.** End the chat helper by returning the message object itself, so all blocks survive:

```python
message = client.messages.create(**params)
return message
```

**Fix 2: make the history helpers flexible.** They should work whether they receive a string, a list of blocks or a full message. Import `Message` and unwrap it when needed:

```python
from anthropic.types import Message

def add_user_message(messages, message):
    user_message = {
        "role": "user",
        "content": message.content if isinstance(message, Message) else message
    }
    messages.append(user_message)
```

`add_assistant_message(messages, message)` uses the same logic with `"role": "assistant"`.

**Follow-on symptom.** After the first fix, display code that expected a string now receives a message object.

**Fix 3: extract text only where it is shown.** A small helper keeps the blocks whose `type` is `"text"` and joins them with newlines, which suits printing the final response for a user:

```python
def text_from_message(message):
    return "\n".join(
        [block.text for block in message.content if block.type == "text"]
    )
```